**When hosting only the sandbox is not enough**

Some teams want an entire agent service inside their own environment rather than only the sandbox in which the agent's code executes, and until November 2026 they had to build such a platform on their own, by Anthropic's account. Anthropic ties this demand to the jobs agents now do unattended, with access to internal systems: triaging alerts, testing releases, fixing broken builds and working through bug backlogs. Its response was the private beta of self-hosted Claude Managed Agents.